Replacing a whole list and appending to it are separate operations in Anthropic's Rust SDK: `tools([…])` does the first and `add_tool(…)` does the second. Both belong to a wider pattern in which each setter carries the name of its field and the required parts of a value are passed to `new(required…)`. When a hand-written helper sends a single request, the type it hands back is `Call`. The anthropic-sdk-rust repository records these naming conventions in its `CLAUDE.md`.